**Which thinking blocks are counted as input**

Whether a block that failed a binding check is counted as input in the beta Messages API depends on what happened to it. Blocks kept in the prompt count, and blocks taken out do not. To tell which applies, send the `thinking-binding-controls-2026-08-01` beta header and look at `input_transformations`: kept blocks are listed as `thinking_mismatch_allowed` and removed ones as `thinking_dropped`. Only the first group contributes to `usage.input_tokens`.